Microsoft Copilot Studio, where users create and customize enterprise-grade agents, added Claude Sonnet 4 and Claude Opus 4.1 as model options on September 24, 2025. With that launch, users could build, orchestrate and manage agents powered by Anthropic models. The uses Anthropic's announcement named were deep reasoning, workflow automation and flexible agentic tasks.